Build engineer Nadia maintains a monorepo with dozens of services and has set up several similarly worded checks in one Claude Code session. She needs to remove exactly one without touching its lookalikes, and she wonders how many more she can add.

Each session-scoped scheduled task in Claude Code, meaning a prompt set to run later or repeatedly within the session, has an 8-character ID. She asks Claude to list her tasks, which uses the `CronList` tool and shows IDs beside schedules and prompts. Then she has Claude pass the right ID to `CronDelete`, the tool that cancels a task by ID.

As for capacity, one session can hold up to 50 scheduled tasks at once. A separate task for each of 60 services would not fit in a single session.